**Q: For a "new chat" button in my Python Agent SDK app, I figured I'd need to construct a second `ClaudeSDKClient`. Is that so? I also need a "stop" button.**

A second client isn't needed. Disconnecting and then reconnecting the same `ClaudeSDKClient` starts a fresh session, and the previous context is cleared. For the stop button, call `interrupt()`, which halts the task Claude is currently working on. In an async command loop, the two actions look like this:

```python
if user_input.lower() == "interrupt":
    await client.interrupt()      # stop the current task
elif user_input.lower() == "new":
    await client.disconnect()
    await client.connect()        # fresh session, earlier context cleared
```

Interrupts are a `ClaudeSDKClient` feature, and the standalone `query()` function doesn't support them.